Tool calls are visible by default when an Agent SDK workshop breakout (`anthropics/agent-sdk-workshop`, Python) runs its agent. Hiding them means replacing the default value `"verbose"` with `"normal"` in the `VERBOSITY` setting of `config.py`. The agentic loop also has a safety cap, which stands at `30` unless it is changed, and the same file holds that limit as `MAX_TURNS`.

```python
VERBOSITY = "normal"  # hides tool calls
MAX_TURNS = 30        # default cap
```